**Q: My understanding is that the slideshows from Explain by Scrimba are plain text slides that stay inside my chat. Is that right?**

No, that is mistaken on both counts. According to Scrimba's listing in the Claude marketplace, the Explain by Scrimba plugin builds its narrated slideshows live, and they contain animations, diagrams, maths and code. The listing also says that the finished explanation is delivered at a shareable scrimba.com link. If you ask your agent to explain an architecture, for example, the result is a narrated slideshow on scrimba.com whose link you can pass to a teammate.